**Why Claude Platform on AWS figures break down by region**

Per-region views in the Claude Console for Claude Platform on AWS result from two rules. First, cost, usage, quotas, batches, files, and Skills are all grouped under the workspace they belong to. Second, every workspace lives in exactly one AWS region, the region of whichever endpoint received the create call. Access follows the same boundary: an endpoint in another region can't reach something created in `us-west-2`. This region binding and roll-up is called workspace scoping.